A news-digest product wants only its release pipeline to reach the Claude API. The developer tried to filter incoming identity tokens by their intended audience alone, and also needs an "either this branch or that one" check.

A federation rule in Workload Identity Federation decides which JWTs may act as a service account, and it offers four matchers: a `subject_prefix`, an exact `audience`, a `claims` map of exact claim values, and a `condition` written in Common Expression Language (CEL) for complex logic. Any combination is allowed, with two constraints. At least one of `subject_prefix`, `claims`, or `condition` must be set, so `audience` by itself is not enough. Anthropic also accepts the JWT only when every configured matcher passes. The developer can keep `audience` and put the either-or logic in a CEL `condition`.